**Two events that may leave plugins behind**

Taking someone out of a Claude Enterprise organization does not take their plugins with them, and deleting that person's account afterward cannot be counted on to do so. The plugins continue to appear in the inventory, tied to the former member's `user_id`. An administrator who wants to look over that content and clear it out has to act on the plugins directly. To find them in the Plugins API, filter by `owner_user_id`.